A university research computing officer is closing out a finished project. The project's federated identity setup in the Claude API organization, one issuer and one rule, is no longer wanted, and he is looking for the calls that retire them.

The operation for this is archive. In the Claude API's Federation endpoints for workload identity federation (WIF), both federation issuers and federation rules are archived by sending `POST` to the resource's path with `/archive` appended:

```
POST /v1/organizations/federation_issuers/{federation_issuer_id}/archive
POST /v1/organizations/federation_rules/{federation_rule_id}/archive
```

The first is Archive Federation Issuer and takes the issuer's ID. The second is Archive Federation Rule and takes the rule's ID. Neither accepts an Admin API key. He needs an OAuth access token with the `org:admin` scope, which comes from `ant auth login --scope org:admin` or from a workload identity federation rule.